To save time, a developer on a recruiting platform copied the system prompt from the Claude-powered job-posting writer into a standalone test script and wrote a fresh Claude call around it. Since then, teammates have changed the production prompt twice. The test script still passes and has never raised an error.

It is now measuring something that customers do not use. Rebuilding the Claude call inside an eval script is a failure mode because the copy diverges from production silently. The runner, the part of an eval that executes each input example, must call the application's actual entry point. In Python, with the app's own function, that looks like this:

```python
from jobs_app import write_posting  # the function production calls

outputs = [write_posting(case) for case in cases]
```

Later changes to the production code are then included in each eval run.